**So I started editing messages in my Claude tool runner loop, and it's as though the tool-call turn never happened. Is that a bug?**

That is the intended behavior. Modifying the messages inside the loop body of the Claude SDK tool runner (beta) is called taking over message history, and for that iteration the runner adds nothing: neither Claude's assistant message nor the tool results from the turn.

From that point the validity of the conversation rests with you. If the turn should count, put two things into the history yourself: the assistant message and a tool result. If your aim is to retry, leaving the turn out is what discards the response so that it can be resent.